Two things must be present in a Claude API request before a script that Claude runs can reach one of your own tools. First, the script needs somewhere to run, so `tools` has to hold the code execution tool, version `code_execution_20260120` or newer. Second, the custom tool has to name that environment as a permitted caller. Together they turn on programmatic tool calling for the tool. The setting that marks the permission is `allowed_callers`; it strongly steers Claude and should not be treated as a security boundary.

```json
{
  "tools": [
    { "type": "code_execution_20260120", "name": "code_execution" },
    {
      "name": "query_database",
      "description": "Execute a SQL query against the database",
      "input_schema": {
        "type": "object",
        "properties": { "sql": { "type": "string" } },
        "required": ["sql"]
      },
      "allowed_callers": ["code_execution_20260120"]
    }
  ]
}
```